`x-api-key` and `anthropic-version` are the two headers on a raw HTTP request to the Claude Models API for Claude Opus 4.8. The first holds the API key, which the command below reads from the `$ANTHROPIC_API_KEY` environment variable. The second is set to `2026-10-21`. The response is JSON describing the model's ID, display name, token limits and capabilities.

```bash
curl https://api.anthropic.com/v1/models/claude-opus-4-8 \
  -H "x-api-key: $ANTHROPIC_API_KEY" \
  -H "anthropic-version: 2026-10-21"
```